**I've just started using the financial-analysis plugin from anthropics/financial-services. Can you walk me through what happens, start to finish, when I run its DCF command?**

The command's stated aim is an institutional-quality discounted cash flow (DCF) model in which comparable company analysis informs the valuation ranges. It gives Claude a workflow of five steps:

1. Gather company information.
2. Run comparable company analysis.
3. Build the DCF model.
4. Cross-check the valuation.
5. Deliver the output.

The peer analysis comes before the model, so its figures are available as benchmarks while the DCF is built and again when the result is checked. The repository's README says that its agents draft analyst work product for review by a qualified professional and that nothing in it is investment advice.